**How large a skill served over MCP can safely be**

A skill that stays within 16 MiB and 512 files, with its `SKILL.md` included in the count, is of a size that every conforming host has to handle. Beyond either figure, support depends on the host, because accepting larger skills is permitted and not required. Server authors are advised against going over. These numbers are the per-skill limits set by the MCP Skills extension.